**Letting Claude decide how much to think, or setting the budget yourself**

A developer who batches requests through `POST /v1/messages/batches` on the Claude API has two ways to configure thinking. In adaptive thinking, Claude chooses when and how much to think, and the setting is `{"type": "adaptive"}`. In manual extended thinking, the developer supplies `budget_tokens`, with a minimum of 1,024, alongside `{"type": "enabled"}`. Either object goes in the optional `thinking` field of an individual request's `params`. Check the chosen model before picking one, because the model determines which `type` values work and what happens if the field is omitted.